A museum's digital team left an agent tagging forty thousand archive records overnight. By morning it had made no progress for hours. Their workaround has been to throw the run away and start a fresh one on the remaining records.

The agent is a Claude Managed Agents session on Claude Platform on AWS, the Anthropic-operated platform reached through an AWS account. There, a session can run autonomously, meaning without any user events, for up to 6 hours. Past that point it requires reauthentication before it continues.

Reauthenticating takes one step: send any user-role event to the existing session. The team doesn't have to create a new session, and the event can be of any kind as long as it has the user role. This 6-hour rule is one of the ways Claude Platform on AWS differs from first-party Claude Managed Agents, so jobs moved over from there should plan for it.